A mid-loop grader fix in `/claude-api hillclimb`, the loop that tunes a Claude-powered app against a fixed eval, has a wide scope. Every variant (each version of the app scored so far) is graded again in place, working from the outputs already stored for it. Order matters: the old grades are set against the new ones before anything is overwritten. That comparison answers two questions, namely how many cases moved and whether the ranking of variants changed.